**Q: What breach notification deadline does /review-contract use for GDPR, and which international transfer mechanisms does it name?**

The /review-contract skill in the legal plugin of Anthropic's knowledge-work-plugins repository gives 72 hours as the data breach notification timeline for GDPR. For cross-border data transfers it names three mechanisms: SCCs (standard contractual clauses), adequacy decisions and binding corporate rules. Both points appear among the key elements Claude reviews in a contract's data protection terms. The skill does not provide legal advice, and qualified legal professionals should review its analysis before it is relied upon.